A team chat bot at a newspaper is meant to post a note whenever a script changes the desk label on a Claude project or adds a new desk name. The developer's prototype compares snapshots every ten minutes.

The organization's Compliance API Activity Feed already records these events. Desk labels are project tags, a tag key with a value, managed through the Claude Admin API in beta (header `ce-project-tags-2026-10-09`). Every request that changes something adds one activity, and the bot can branch on its `type`:

```text
claude_project_tag_key_values_updated   a value was added
claude_project_tags_updated             tags were set or removed
```

There is one gap to plan for. A request can return a `503` error and still make its change, and the feed might then hold no activity for it. After such an error, reading `GET /projects/{claude_project_id}/tags` shows what the project carries now.